**On Windows I set some Claude Desktop 3P keys under HKLM and the rest under HKCU, expecting them to combine. The HKCU ones do nothing. Why?**

The two policy hives aren't merged. Claude Desktop on third-party (3P) can read managed configuration from `HKLM\SOFTWARE\Policies\Claude` (machine) or `HKCU\SOFTWARE\Policies\Claude` (user), but once machine policy is present under `HKLM\SOFTWARE\Policies\Claude`, the app ignores `HKCU\SOFTWARE\Policies\Claude` entirely. Your user-level keys are being skipped for that reason, so move them into the machine hive next to the others.

Separate from both hives, the local (user) configuration on Windows is read from the directory `%LOCALAPPDATA%\Claude-3p\configLibrary\`.